**Where do copies of my Anthropic workspace's transcripts go, and what are the "cases" that travel with them?**

The `anthropic_beta_workspace` data source in the Anthropic Terraform provider answers this through `inference_data_privacy.transcripts_storage`. That read-only attribute says where copies of the workspace's transcripts and its cases go. Cases are Anthropic's safety findings about those transcripts. The nested attributes are `external`, `internal` and `none`, and a recent change may not have taken effect yet. Two conditions govern whether you see a value: Terraform reads `inference_data_privacy` only if `efs-2026-10-01` is in `betas`, and `transcripts_storage` has a value only if the corresponding feature is enabled.